"A book light" is on Priya's list for her niece, but she has no idea which one to buy or whether any shop near her office stocks it. She has been opening a dozen browser tabs over lunch and comparing them by hand. Web Search in Claude handles this step. With it enabled, Claude can find specific products, check availability at local stores, and bring up gift ideas drawn from current trends and reviews. Priya enables Web Search and asks Claude for particular book lights with good reviews that she could pick up nearby. If she has the new Claude experience, she won't find a web search toggle to switch on, because Claude searches the web by itself when doing so helps. Web Search is optional for gift planning; general brainstorming works without it.